Diners in a food-delivery app leave one-line comments, and the app must tag each as happy or unhappy right away. The developer's keyword list keeps missing phrasings, and she wants a fast, cheap model for this small job.

Claude Haiku, model ID `claude-haiku-5-5` on the Claude API, fits. It costs $0.10 per 1M input tokens and $0.50 per 1M output tokens, and it should be used only for simple, speed-critical tasks such as positive/negative classification. This Python SDK call uses `max_tokens=1024` and sets effort to low through `output_config`:

```python
simple_response = client.messages.create(
    model="claude-haiku-5-5",
    max_tokens=1024,
    output_config={"effort": "low"},
    messages=[{"role": "user", "content": "Classify this as positive or negative: ..."}]
)
```

Broader work in the app belongs elsewhere: `claude-opus-5-6` is the default for most tasks, and `claude-sonnet-5-6` suits high-volume production workloads.